After a team changes its name, its Claude Platform workspace can be updated to match, provided it isn't the organization's default workspace, which can't be renamed (nor archived or deleted). The color can be changed in the same place. In the Claude Console, pick the workspace from the list and open its three-dot **More actions** menu. The option to choose is **Edit details**, and the changes need to be saved.